**Q: We've connected a custodian but no portfolio platform. What will `/pre-meeting` fill in?**

In this skill from Anthropic's Claude for Financial Advisors plugin, a connected custodian contributes open account alerts and scheduled transfers. Where it supplies the shared figures, it also provides accounts and AUM, holdings, cash, gains, large flows, distribution activity, and tax-loss harvesting candidates from positions with unrealized losses. The AUM figure is noted as covering the custodian's accounts only, so a partial total never reads as the household's.

A custodian reports no RMD (required minimum distribution) status, which comes from the CRM or the advisor. It also supplies no performance vs. benchmark and no drift; with no portfolio platform connected, those read "— pending [portfolio platform]".